Which repository, mounted where, with what token? Those three questions define a GitHub repository mounted on a Claude Managed Agents session. In Go, the address is a bare string in `URL`, for example `"https://github.com/org/repo"`, and the GitHub token is a bare string in `AuthorizationToken`. Only the location needs `anthropic.String(...)` around it, in `MountPath`. The struct that holds all three answers is `anthropic.BetaManagedAgentsGitHubRepositoryResourceParams`.

```go
resource := anthropic.BetaSessionNewParamsResourceUnion{
    OfGitHubRepository: &anthropic.BetaManagedAgentsGitHubRepositoryResourceParams{
        URL:                "https://github.com/org/repo",         // plain
        AuthorizationToken: "ghp_your_github_token",               // plain
        MountPath:          anthropic.String("/workspace/repo"),   // wrapped
    },
}
```